**Listing skills from a Microsoft Foundry resource**

Someone using Claude through Microsoft Foundry needs two values to retrieve skills with curl: the resource, which forms the start of the hostname, and the Foundry API key. The key is sent in a header named `api-key`, and the two values are read from `ANTHROPIC_FOUNDRY_RESOURCE` and `ANTHROPIC_FOUNDRY_API_KEY`.

```bash
curl https://$ANTHROPIC_FOUNDRY_RESOURCE.services.ai.azure.com/anthropic/v1/skills \
    -H 'anthropic-version: 2026-10-21' \
    -H "api-key: $ANTHROPIC_FOUNDRY_API_KEY"
```

The operation invoked here is List Skills, reached under `/anthropic/v1/skills`.